**Q: I was taught to vary my vocabulary so writing doesn't feel repetitive. In my Agent Skill I alternate between "field," "box" and "element." Does that matter to Claude?**

It does, and the habit works against you here. In a Skill, pick a single term for each concept and keep it from start to finish, since consistent terminology helps Claude parse the instructions and follow them. Three examples:

* Write "API endpoint" every time, without mixing in "URL," "API route" or "path."
* Write "field" every time, without switching to "box," "element" or "control."
* Write "extract" every time, without rotating through "pull," "get" or "retrieve."

For your Skill, settle on "field" and replace the other two words wherever they refer to the same thing.